**Answering a question that spans several documents with Claude and LlamaIndex**

Some questions cannot be answered from a single file. Comparing Uber's revenue growth with Lyft's, for example, needs figures from both companies' filings. One approach is decomposition: split the complex query into simpler sub-questions, answer each of them, and generate the response from those results. In LlamaIndex's Python library, the component that does this is `SubQuestionQueryEngine`. A worked example that uses Claude Opus 5.5 as the language model appears in the Claude Cookbook under the title "SubQuestionQueryEngine" (published March 1, 2024).